# Review Comments on a Claude Code Rollout Plan for GitHub Enterprise Server

An engineer drafted this plan for using Claude Code with the company's self-managed GitHub Enterprise Server (GHES) instance. The company is on a Team plan, and GHES support covers Team and Enterprise plans.

```text
1. Wait until every repository is approved, then install the GitHub App.
2. Offer Claude Security to all teams.
3. Report contribution metrics for GHES repositories.
4. Tell developers that cloud sessions cannot move to the terminal.
```

**Line 1.** The wait is unnecessary. Once the Claude Code GitHub App exists on the GHES instance, an admin installs it from the GitHub App page on whichever repositories or organizations Claude should access. A subset is enough to begin, and more can be added later.

**Line 2.** Check the plan first. Claude Security does support GHES, but it is a public beta for Enterprise plans, found at claude.ai/security. A Team plan gets GHES support without meeting that condition.

**Line 3.** Replace this item. Contribution metrics need repositories hosted on github.com, so GHES repositories are not covered. Usage metrics for work in GHES repositories still appear on the analytics dashboard, and the report can draw on those.

**Line 4.** This statement is incorrect. Teleport sessions are supported with GHES, and the `--teleport` flag moves sessions between the cloud and the terminal.